To control data protection, access requirements and conditional launch for Claude on employees' iPhones and iPads (version 18.0 or later), an IT admin on an Enterprise plan creates an Intune app-protection policy for Claude for Intune, Anthropic's managed iOS app. The path in the Microsoft Intune admin center runs from "Apps" to "Protection," found under Manage apps, then "+ Create" and the "iOS/iPadOS" platform. After naming the policy on the Basics tab, the admin moves to Apps and chooses "Selected apps" for "Target policy to." The Data protection, Access requirements and Conditional launch settings are then set as needed.